**Q: Can I pass `inference_geo` when I call Claude through Vertex AI? It's just a request parameter, right?**

It is a parameter, but Google Cloud Vertex AI doesn't support it. `inference_geo`, Claude's data residency parameter, is generally available (GA) in exactly two places: the first-party Claude API and Claude Platform on AWS, the Anthropic-operated offering on AWS. Amazon Bedrock and Microsoft Foundry lack it too.

Two API endpoints follow the same pattern, so check for them while you're auditing the code. Message Batches (batch processing) and the Models API (model listing) are GA on those same two platforms and unsupported on Bedrock, Vertex AI and Foundry. If your design needs any of the three, use the Claude API or Claude Platform on AWS, or take a different approach.